**Computer use: data that it processes and collects**

Computer use is the beta feature, offered to commercial customers through the Anthropic API, with which Claude operates a computer's interface. When a user prompts it, computer use processes and collects screenshots from the computer's display, together with that user's Inputs and Outputs (what the user submits and what Claude returns). Anthropic will not collect any additional data from users' computer interface.